Marcus writes product copy for a camping gear company. Before drafting a title for a new lantern, he wants to see which search terms are tied to a given product, find related terms, and check how rankings have moved.

The Helium 10 plugin for Claude, which gives access to Helium 10 data directly in Claude, lists five tools with keywords in their names:

- `analyze_keywords`
- `get_keywords_by_asin`
- `get_keywords_by_keyword`
- `get_keywords_new_suggestion`
- `get_keywords_rank_history`

The names match parts of the plugin's description in the Claude marketplace, which says users can query keyword and ASIN data and extract insights from rank tracking. Going by the names, `get_keywords_by_asin` starts from an ASIN, `get_keywords_by_keyword` starts from another keyword, and `get_keywords_rank_history` concerns past rankings. Marcus's company needs an active Helium 10 Diamond plan; lower tiers are not supported.